**Where does the value for `resume=` come from when a Claude Agent SDK server handles a follow-up message?**

It comes from the first turn's `ResultMessage`. In the Claude Cookbook recipe "Hosting your agent", the Python server `hosting/server.py` cannot choose the SDK's session ID, because the SDK generates it. The server therefore lets the first turn run, learns the ID from that turn's `ResultMessage`, and records it in a map keyed by the caller's `session_id`. When another request reaches `POST /sessions/{session_id}/messages` with the same `session_id`, the server looks up the SDK's ID and passes it to `resume=`, which continues the stored conversation. Note that `resume=` receives the SDK's internal ID and not the identifier the caller put in the URL.